Shell permission prompts in Claude Code once offered a command explanation through `Ctrl+E`. That explanation was removed in v2.1.257, and the `permissionExplainerEnabled` key went with it in that version. The key had belonged to the global config group, whose file is `~/.claude.json`, and not to the user, project, local, or managed settings files.